Per-message effort is a beta feature that changes the effort level within a Claude Fable 5.2 conversation while keeping the prompt cache. It uses the `mid-conversation-output-config-2026-07-01` header and works only on platforms where it is available. Each change holds until another one replaces it. With it, one workflow can mix levels, for example planning and iterating at `medium` and then raising effort for the long, unattended part.